**Q: The SDK rejects Managed Agents webhooks older than about five minutes. Won't late retries fail that check? Also, can I log `webhook-timestamp` as the time the event happened?**

Retries pass the check, because the `webhook-timestamp` header is stamped anew on each delivery attempt. The freshness test in the Python SDK's `client.beta.webhooks.unwrap()` therefore sees a recent time on a retry as well.

That same behavior makes the header the wrong value for your log. It records when the attempt was made, so two deliveries of one event can show different timestamps. For the time the event occurred, read the top-level `created_at` field in the payload, which looks like this:

```json
"created_at": "2026-03-18T14:05:22Z"
```